Five steps lead from a first permission request to the launch of a Zoom meeting or session in the flow that the partner-built Zoom plugin for Claude recommends. The app begins by asking for media permissions and enumerating devices, then runs targeted diagnostics on the chosen microphone, camera and speaker. A comprehensive network probe follows, and its final report is collected. Next, a readiness policy is applied and next steps are presented. Launch comes last and happens only if that policy permits it. The plugin calls this flow the Probe SDK preflight readiness gate.